**I figured each verifier starts the moment its own subagent finishes. Is that how the orchestration example schedules things?**

No, the work runs as two waves. In Anthropic's Python orchestration mode example for the Claude API, `run_workflow` collects every subagent result first and then verifies them all, reusing one thread pool:

```python
with concurrent.futures.ThreadPoolExecutor(max_workers=MAX_CONCURRENT) as pool:
    results = list(pool.map(run_one, subtasks))
    verify_prompts = [
        verify_prompt_for(task, result) for task, result in zip(subtasks, results)
    ]
    verdicts = list(pool.map(run_one, verify_prompts))
```

Here `run_one` runs a single subagent on a prompt, `verify_prompt_for` builds the checking prompt, and `MAX_CONCURRENT` caps how many subagents are in flight. The output is one joined string in which each `[agent N: task]` result is followed by its `[verify N]` verdict. The orchestrator, meaning the main agent that called the Workflow tool, can then weigh each result together with its verdict.